Years ago, someone at an event-photography platform set organization-wide Google Cloud rules after a folder was deleted by accident. Now a developer there wants to know which inherited rules could block a new bucket for Claude's safety records.

The bucket is for customer-owned storage in Enterprise Frontier Safeguards (EFS, in beta), which keeps a workspace's Sealed Safety Data in the customer's cloud account. Five constraints need a look before the Terraform setup file is applied:

| Constraint | Requirement |
| --- | --- |
| `constraints/storage.softDeletePolicySeconds` | Must allow 0 |
| `constraints/storage.retentionPolicySeconds` | Must not apply to this project |
| `constraints/cloudkms.allowedProtectionLevels` | Must allow `HSM` |
| `constraints/gcp.restrictCmekCryptoKeyProjects` | Must allow this project |
| `constraints/gcp.resourceLocations` | Must allow the bucket's region |

The retention constraint is the odd one out. The other four must permit a specific value, whereas `constraints/storage.retentionPolicySeconds` should not cover the project at all.